**Cloud commands fail although sign-in worked**

A machine-learning engineer uses Claude Desktop on Vertex AI and logs in with Sign in with Google. After an update, a hook of hers that calls Google Cloud begins to fail, and so do cloud commands in the Code tab.

Claude Desktop v5.1231.0 (2026-11-10) changed Sign in with Google on Vertex AI. Three kinds of things that call Google Cloud now need the person's own Google Cloud credentials on that computer: hooks, MCP servers on the computer, and commands in the Code tab. One way to supply them is:

```
gcloud auth application-default login
```

She runs it on the computer where Claude Desktop is installed, and repeats it on her second machine, since the credentials are needed on each computer.